**Worked example: building a detection coverage map in an afternoon**

Suppose a security team has been asked to "improve detection." Anthropic's Zero Trust for AI agents guide considers such a general goal less useful than knowing which attacker techniques the team can detect and which it cannot. The urgency comes from attacker speed: the guide warns that days-long response processes are too slow when exploits appear within hours of a patch, and that agentic adversaries might hit hundreds or thousands of systems in the time one human reviews one alert. It counts fast security operations as the other half of the work, alongside securing the agents an organization deploys.

**Pick a vocabulary.** The team maps its coverage against MITRE ATT&CK, a standard vocabulary of attacker techniques that most detection tools already use.

**Set priorities.** It puts lateral movement and credential access first. According to the guide, those are the areas where AI-accelerated attackers will get the most leverage from compromised agent identities.

**Run tests.** The team turns to Atomic Red Team, an open-source library of small, safe tests mapped to ATT&CK techniques, and runs a handful of them.

**Check the logging.** For each test, it looks at whether its existing logging actually detected the activity and records the answer beside the technique.

The guide describes running the tests and checking the results as a one-afternoon exercise that produces a concrete coverage map. The team now holds a list of tested techniques marked as detected or missed, and any misses under lateral movement or credential access are the ones its priorities tell it to address first.